# A note to a teammate porting our streaming code to Claude Managed Agents

You wrote our Messages API streaming handler, so here is what to expect from event deltas, the beta preview events (`managed-agents-2026-04-01` header) on a Managed Agents session stream.

The handler won't transfer as it stands, and the mismatch is intentional. A previewed `agent.message` consists of one `event_start` and then only `event_delta` events. Content blocks get no start or stop events, and the previewed event has no stop event of its own. Our check for `content_block_delta` will never match, because the type here is `content_delta`:

```json
{
  "type": "event_delta",
  "event_id": "sevt_01abc...",
  "delta": {
    "type": "content_delta",
    "index": 0,
    "content": {"type": "text", "text": "The build failed because"}
  }
}
```

Read the fragment from `delta.content.text` and the block position from `delta.index`. The top-level `event_id` says which event is growing.

Notice what the object lacks. Neither preview type has its own `id` or `processed_at`. You tie things together with the previewed event's identifier, which shows up as `event.id` in `event_start`, `event_id` in each delta, and `id` in the buffered `agent.message`. With no stop event, the preview finishes when that buffered message or `span.model_request_end` comes through.

Before rewriting the accumulator, consider deleting it. Every SDK that supports event deltas ships an accumulator helper that tracks `index` (`Index` in C# and Go); in Python it is `accumulate_managed_agents_event`. Write your own only if we need custom bookkeeping. That version is a temporary map keyed by `(event_id, index)`, applied to the generated event types, and it works in any language.